The DrugBank plugin for Claude lists tools for working with projects, which are pages of data and note blocks. The project tools are `create_project`, `list_projects`, `get_project`, `set_project_status` and `update_project_overview`. The block tools are `get_block`, `add_data_block`, `add_note_block`, `update_data_block`, `update_note_block`, `refresh_data_block`, `move_block`, `restyle_block`, `remove_block` and `mark_block_reviewed`. The connector writes to a user's own DrugBank projects when the user asks it to.